The Nonprofit Workflow Improvement Assessment, the form artifact Claude built in Claude Academy's workflow improvement planner example for Claude.ai, included several interactive elements. A visual progress bar showed a percentage. Conditional inputs used checkboxes that revealed text fields when selected. Back and continue buttons moved between sections. An export function generated a formatted prompt that could be copied or downloaded and then used with Claude to get workflow improvement recommendations.